A person who has built a dashboard, calculator or other artifact by describing it to Claude may want the rest of the company to find it. The work can be listed on the company's Explore page, and it need not stay there, since every creator can take their own work off and owners can remove any item. To share it in the first place, the creator confirms that the setting named "Show on Explore" is on.